**Q: I use Claude Code through the desktop app and never touch a terminal. Can I add plugins there? I can't find the menu item my friend described.**

You can, in a local or SSH session in the desktop app's **Code** tab. Click the **+** button beside the prompt box and select **Add plugins**.

The menu doesn't always look the same, which may explain the mismatch. If it shows **Plugins** rather than **Add plugins**, select **Plugins** and then **Browse plugins**. If **Browse plugins** is missing, select **Manage plugins**.

The plugin browser then opens with the plugins from your marketplaces (plugin catalogs). Select the one you want, such as `commit-commands`, and choose a scope: your user account, this project, or local-only.